Checking messages from an answering service, setting up follow-up To Dos, and changing who is on call and the way that person is reached are tasks that can be handled from Claude. Access depends on the user's own client portal login. The marketplace plugin that lists these abilities is Kauneonga, which comes from Kauneonga LLC and is marked as Anthropic verified.